Before approving a new debugging tool for her company's laptops, an IT administrator named Leila asks what could go wrong with it. Her developers want the MCP Inspector, the reference tool for testing MCP servers, and she needs a checklist for her review.

The Inspector's security threat model supplies one, in five areas: the web backend's token, Docker, secret storage, stdio servers, and the daemon of `mcpdo`, the experimental connection client.

Two concrete points help her start. Launching the web client prints a URL carrying a per-launch API token. Secrets (OAuth tokens, OAuth client secrets, and stdio `env:` values) go into the OS keychain when one is available. Without a keychain, as on Linux without libsecret or a Secret Service, headless and SSH sessions, Termux, and containers with a mounted volume, they are saved to `~/.mcp-inspector/secrets.json`, unencrypted unless a key is supplied.